# Troubleshooting: `@Claude` returns a notice instead of an answer (Claude Tag)

**Symptom.** You mention `@Claude` in a Slack channel to test Claude Tag and get a status message in place of a reply. The wording identifies the cause.

**"Claude isn't on in this channel yet."**
*Cause:* setup is incomplete. Claude Tag stays off until the **Launch Claude Tag** step is finished.
*Fix:* finish setup, then mention `@Claude` again. A channel that was turned off after launch shows a different notice.

**"Claude Tag has been turned off for your Claude organization…"**
*Cause:* the **Enable Claude Tag in Slack** switch is off.
*Fix:* ask an Owner to turn it on at `claude.ai/admin-settings/claude-tag`.

**"Claude Tag is unavailable because Routines aren't enabled for your organization…"**
*Check:* the **Scheduled tasks** switch at **Organization settings > Capabilities**.
*Fix:* if the switch is off, an admin turns it on, after which anyone can mention `@Claude` again. If it isn't off, contact your account team.

**"Couldn't check this channel just now"**
*Fix:* send another `@Claude` mention.

**"Something went wrong starting a session"**
*Fix:* retry first, and look into session-start problems if the message persists.

**Related console error.** While checking settings you may open the **Slack** page, or a workspace or channel page, and see "Couldn't load Slack scopes. Reload the page to try again." Reload the page.